# How to show thinking progress while streaming from the Claude Messages API

A user interface can show that Claude is still reasoning even when the reasoning text is withheld. The beta Messages API supports this through the `estimated_tokens` field on `thinking_delta` stream events.

**Step 1: set the beta.** Include `thinking-token-count-2026-05-13` in the `anthropic-beta` header. With that beta set, the field is always present on `thinking_delta` events.

**Step 2: expect nulls.** Presence does not mean a number. The value is `null` unless two conditions hold together: thinking text is being withheld (for example, `thinking.display` is `"omitted"`), and a count is due.

**Step 3: add up the counts.** Each number estimates the thinking tokens generated since the previous count in the response, so the running sum is the progress figure. In the same loop, append each `thinking` fragment to rebuild the text of the block, since the full value is the concatenation of successive fragments. This Python code works on events already parsed from JSON:

```python
progress = 0
thinking = {}

for event in events:
    if event["type"] != "content_block_delta":
        continue
    delta = event["delta"]
    if delta["type"] == "thinking_delta":
        i = event["index"]
        thinking[i] = thinking.get(i, "") + delta["thinking"]
        if delta.get("estimated_tokens") is not None:
            progress += delta["estimated_tokens"]
```

**Step 4: keep the sum out of cost reports.** Counts are non-negative multiples of a fixed quantum, and they are emitted at a rate-limited cadence. The result is a display hint that is lossy on purpose and is not billable. Read `usage.output_tokens` for the authoritative number.